A QA engineer builds an agent that clicks through a desktop accounting program on a very large monitor. Big photos in ordinary messages have always gone through, but the agent's full-size screen captures come back with a validation error.

The difference lies in how the image reaches Claude. The Claude API normally resizes oversized images automatically, up to its request limits. Screenshots and zoom images returned to the computer use and browser use toolsets are an exception. They travel in a `tool_result`, the block that carries a tool's output back to Claude, and the API rejects such an image when it exceeds the model's limits instead of shrinking it.

The fix belongs in the engineer's application. It shrinks each capture to fit the model's limits before returning it, and later scales Claude's coordinates up to the screen.